**My Managed Agents session already has a GitHub repo and the GitHub MCP server. Now the agent needs a data file that isn't in the repo, plus some non-GitHub tools. Options?**

Claude Managed Agents (beta) covers each need with a separate feature. For the data file, mount it in the sandbox: files can sit alongside your GitHub repositories, so it doesn't have to be committed to the repo. For the tools, use the MCP connector, which connects more MCP servers and gives the agent additional tools beyond GitHub's. Watch the networking if your environment is `limited`. Session creation fails with a 400 error when the agent declares an MCP server whose host isn't in `allowed_hosts`, unless `allow_mcp_servers` is `true` in the environment's networking.